Lecturers at a university complain that remote seminars stutter and blur, and a network engineer wants measurements that could separate a slow connection from an overloaded laptop. Zoom QSS (Quality of Service Subscription) reports seven quality metrics, as listed in the QSS monitoring use case of the partner-built Zoom plugin for Claude.

Four of them describe how data moves: bitrate is the data transfer rate, latency is network delay, jitter is the variation in latency, and packet loss counts lost data packets. Two describe the picture: resolution is the video resolution, and frame rate is the video's frames per second (FPS). The seventh, CPU usage, is the client's CPU load. With these, the engineer can compare network figures against the load on a participant's machine.